A hobbyist named Greta is exposing a function from her home automation setup that reports whether the garage door is open. It takes no arguments at all, and she is not sure what to write where the parameters would normally go.

The Model Context Protocol (MCP), specification version 2026-07-28, gives two valid ways to write `inputSchema` (the JSON Schema for a tool's parameters) when a tool has no parameters. The recommended one accepts nothing except an empty object:

```json
{ "type": "object", "additionalProperties": false }
```

The other is also valid but looser, since it accepts any object, including one that carries properties:

```json
{ "type": "object" }
```

Greta picks the first so that her schema states plainly that the garage tool takes no input. Setting `inputSchema` to `null` is not an option, because it must be a valid JSON Schema object.